Darius is a cloud engineer at an architecture firm that runs its infrastructure on Azure. His manager asks him to have Claude's data encrypted with a key belonging to the firm, and Darius worries that he will have to open an account with a different cloud provider just to hold it.

He doesn't need to. Customer-managed encryption keys (CMEK), which eligible organizations on Enterprise plans and the Claude Platform can use, work with three key services: AWS KMS, Google Cloud KMS, and Azure Key Vault. The organization provisions the key in its own instance of one of them, and Anthropic then uses it to encrypt certain data in Claude. Darius would create the key in the firm's Azure Key Vault. The "Customer-managed encryption keys" page in the Claude API Docs offers a setup guide for each cloud provider.